**Q: Before I pitch MCP tunnels in Claude Enterprise to my manager, what are the ways to deploy one, and does setup include any proof that it works?**

There are two routes, and your infrastructure decides between them. Helm deploys the tunnel on a Kubernetes cluster, and Docker Compose deploys it on a Linux host. Both setups include testing a tool call, so you get a working check whichever one you pick. That test also matters during migration. When you replace a research preview tunnel whose page shows the banner "This is a beta tunnel", you build the new install next to the old one and follow the Helm or Docker Compose setup through the test tool call. The connectors that you didn't add during setup come after that.